Before each send, a Rust tool that reviews screenplay drafts wants to show the writer how large the request is. The current trick divides the character count by a guessed constant, and an earlier attempt at a real measurement rebuilt the whole prompt a second time by hand.

Token counting in Anthropic's Rust SDK (in beta) replaces the guess and needs no second copy. `MessageCountTokensParams::from(&params)` converts the `MessageCreateParams` already built for the request, and `client.messages().count_tokens(...)` accepts the result:

```rust
let params = MessageCreateParams::new(
    "claude-opus-5-6",
    [MessageParam::user("Review this scene: ...")],
    16000,
);
let count = client
    .messages()
    .count_tokens(MessageCountTokensParams::from(&params))
    .await?;
```

The conversion borrows `params`, so the same value can go to `client.messages().create(&params)` afterwards.